Paulo pointed Claude Desktop at the `ssh.exe` that ships with Git for Windows under Program Files. The terminal clearly runs that program, yet the log shows that something else made the connection.

He set `sshClientPath` and left `sshTransport` unset. With `sshTransport` unset or `auto`, Claude Desktop on Windows uses its built-in SSH client when `sshClientPath` names a client that isn't Microsoft OpenSSH 9.4 or later and doesn't start with `%LOCALAPPDATA%\`. The app still runs the named program to read the user's SSH configuration and to run the SSH remote session's terminal.

For a client that isn't Microsoft's to make the connection, Paulo needs Claude Desktop 3.6556.1 or later and both `sshClientPath` and `sshTransport` set to `system-openssh`'s requirements in machine policy: the absolute path in the first, `system-openssh` in the second. Further conditions apply, including OpenSSH 8.5 or later, and it suits single-user devices only.